**NextAuth.js v4 with a custom token request for Sign in with Claude. NextAuth verifies the ID token signature anyway, right?**

No. With its token request replaced by yours, NextAuth.js v4 skips two sets of checks that the Sign in with Claude flow (currently in beta) requires. The first is Step 2, where the `state` and `iss` values on the callback are checked. The second is Step 4, where the ID token from `auth.claude.com` is validated, and the signature check is among the things skipped. Your own code has to take over both jobs. Check `state` and `iss` when the callback arrives, and validate the ID token, including its signature, before you use its claims to create or link the user's account.